**I set a marketplace allowlist, but members still see Anthropic's plugins and can still upload zips in claude.ai. Did I configure it wrong?**

Probably not. In claude.ai, a Team or Enterprise organization's marketplace allowlist and blocklist don't check Anthropic-built marketplaces or uploaded plugins, so each needs a different control.

For an Anthropic source, open **Marketplaces** in **Organization settings**, find the catalog's row, choose **Remove from organization** in its menu, and confirm with **Remove**.

For uploads, turn off **User-created skills** on the **Policy** tab of **Plugins & skills**, or **Members can create plugins** if **Policy** is its own page. That switch is broader than uploads: it also takes the other plugin options out of members' **Add** menu, such as adding a marketplace by URL and **Create with Claude**.